**Q: I assume I need to set `source = "custom"` on my `anthropic_skill` so it's marked as ours?**

No, the top-level `source` attribute is read-only. It reports where the skill comes from and is `custom` for a skill that Terraform manages. It is separate from the `source` argument inside a `file` block, which is a path on disk.

The `anthropic_skill` resource in the Anthropic Terraform provider has seven read-only attributes:

- `id`: the skill's unique identifier
- `type`: the object type
- `created_at`: when the skill was created
- `updated_at`: when the skill's latest version was last updated
- `latest_version_id`: the ID of the newest version
- `source`: where the skill comes from
- `source_sha256`: the SHA-256 of each file uploaded through a `file` block's `source`, keyed by `path`